**Q: I'm trying to create an Admin API key in Claude Console, and our Claude Enterprise parent organization isn't in the list. Is something wrong with my permissions?**

Nothing is broken; the parent is never listed there. A Claude Enterprise parent organization exists to centralize identity across all of its linked organizations. It carries no workloads and doesn't appear anywhere in Claude Console. The only organizations that Claude Console shows are the Claude Console organizations linked beneath the parent. If your goal is to call the Compliance API, there are two routes: a Compliance Access Key created in claude.ai by the primary owner or an organization owner, or a Console Admin API key created by an organization admin in Claude Console for Activity Feed access.